An Android developer named Tomasz comes back from lunch to find that the automated review of his pull request never finished. He considers pushing an empty commit to nudge it.

Code Review, Claude Code's reviewer for GitHub pull requests, has a direct way to retry. His **Claude Code Review** check run is titled **Code review timed out**, and the same approach works for **Code review failed**. He first confirms that the summary doesn't say a new review of this commit was queued automatically, since in that case he would simply wait. It doesn't, so he posts a new top-level comment on the pull request:

```
@claude review
```

The command belongs at the start of a top-level comment, not in an inline comment, a review body, or an edit. The commenter needs write, maintain, or admin permission on the repository.